**Q: Writing a parser for server-side fallback usage. Which fields does each `usage.iterations` item have, and how do I tell the refused try from the answer?**

In server-side fallback (Claude API beta, header `server-side-fallback-2026-07-01`), which retries a refused request on another model, each entry has `type`, `model`, `input_tokens`, `output_tokens`, `cache_read_input_tokens` and `cache_creation_input_tokens`. In this example, `claude-fable-5` declined and has type `message`; the model that answered, written as the placeholder `FALLBACK_MODEL_ID`, has type `fallback_message`, and its counts equal the top-level `usage`.

```json
{
  "usage": {
    "input_tokens": 412,
    "output_tokens": 264,
    "iterations": [
      {
        "type": "message",
        "model": "claude-fable-5",
        "input_tokens": 535,
        "output_tokens": 0,
        "cache_read_input_tokens": 0,
        "cache_creation_input_tokens": 0
      },
      {
        "type": "fallback_message",
        "model": "FALLBACK_MODEL_ID",
        "input_tokens": 412,
        "output_tokens": 264,
        "cache_read_input_tokens": 0,
        "cache_creation_input_tokens": 0
      }
    ]
  }
}
```